Custom content is the Claude API citations document type in which the developer supplies a list of content blocks and the API applies no additional chunking. Plain text and PDF documents, by contrast, are split by sentence. Custom content is the best fit for lists, transcripts, special formatting, and cases that need more granular citations. Its citations give locations as block indices, which are 0-indexed.